A company that wants Anthropic's courses on AI and Claude inside its own learning platform can add links to them there or on its website. It can't license the material or obtain copies to host internally, as Anthropic offers neither. Proposals to create content together aren't being accepted at present either, owing to the volume of requests. These terms apply to Claude Academy, Anthropic's learning site at academy.claude.com.